Two checks come before any text swap that Claude requests: the old text has to match the file exactly, and it should match in only one place. Performing the second check is the job of your application, which runs the Claude API's text editor tool (`str_replace_based_edit_tool`) client-side. When the count is zero or greater than one, the application replies with a suitable error message. The command governed by these checks is `str_replace`.